Agent Skills, Anthropic's folders of instructions and resources for agents, can include scripts that serve as tools. Anthropic argues that traditional tools have problems: some have poorly written instructions, the model can't always modify or extend them, and they often bloat the context window. Code, by contrast, is self-documenting, modifiable, and doesn't need to be in context at all times. In this example skill, `apply_template.py` is such a script:

```
brand-style-guidelines/
├── SKILL.md
├── docs.md
├── slide-decks.md
└── apply_template.py
```